Guests using a hotel's concierge chat, built in Go, complain that follow-up questions go nowhere. The server sends only the newest line to Claude, so earlier turns never appear in the request.

The Anthropic Go SDK handles multi-turn chat with a growing `[]anthropic.MessageParam` slice. After each reply, `message.ToParam()` converts the response into a form that can go back into that slice. The guest's next line is appended after it, and the entire slice is sent again.

```go
params := anthropic.MessageNewParams{
	Model:     anthropic.ModelClaudeOpus5_6,
	MaxTokens: 1024,
	Messages: []anthropic.MessageParam{
		anthropic.NewUserMessage(anthropic.NewTextBlock("Suggest a day trip.")),
	},
}
message, err := client.Messages.New(context.TODO(), params)
if err != nil {
	panic(err)
}

messages := append(params.Messages, message.ToParam())
messages = append(messages, anthropic.NewUserMessage(
	anthropic.NewTextBlock("What should I pack for it?"),
))
params.Messages = messages

message, err = client.Messages.New(context.TODO(), params)
```

The second call now includes the first question, Claude's answer and the follow-up.